**Two causes behind `invalid_scope`**

`invalid_scope` on a pushed authorization request to `auth.claude.com` can come from either of these situations in Linked billing, a beta feature of Claude Platform OAuth:

- The request asks for a scope that the OAuth app doesn't have.
- The app's scopes were changed in the last few minutes, and the change hasn't reached `auth.claude.com` yet.

The second case clears with time: wait, then send the request again. The app's **Permissions** tab in the Claude Console shows which scopes are turned on.